Claude in Chrome, in third-party (3P) deployments with the Enterprise Admin Console, changed in Claude Desktop v20.24353.0 (2027-01-05): from that release on, it also ran where `isLocalDevMcpEnabled` is `false`. An administrator who wants to keep it off has to turn off Claude in Chrome in the console.